Femi extracts structured invoice data, and now and then `message.parsed_output`, the method that returns a structured output as a parsed model, comes back `nil`. His client is supposed to continue unfinished answers, so he had not planned for this.

`BetaAutoResumeMiddleware`, a beta part of the Anthropic Ruby SDK, finishes turns that stop early, but not in every case. The API does not resume every request, for example one with a small `max_tokens`. If a request that resumes the turn fails, the call raises that request's error.

When a block was cut off and the turn was not resumed, the block is in `incomplete_content`, not `content`. Because `parsed_output` only reads `content`, it is `nil` for an answer that is still cut off, unless a complete text block comes just before it. Femi's code should handle the raised error, check for `nil`, and look in `incomplete_content` for the partial block.